Tomás moved from customer support to an on-call rotation last week. A teammate suggested having Claude "watch the monitors", and Tomás pictured the screens on the office wall. He needs to know what is actually being watched before he writes a request.

In Claude Tag's use case for watching monitors and alerts, a monitor is an automated check in a tool like Datadog or PagerDuty. It fires an alert when a metric crosses a threshold. A check on checkout error rate that trips above a set level would be a monitor, and the message that it fires would be the alert.

Claude Tag works on top of those tools from Slack: it checks their dashboards or investigates alerts as they arrive. The channel needs a Monitoring connection so Claude can read dashboards and alert state.